**Giving context for a permission request in the TypeScript Agent SDK**

A custom approval prompt may need to say why it appeared, which file is involved and whether a sub-agent is asking. The TypeScript Agent SDK hands this context to the `canUseTool` callback. The reason arrives as `decisionReason`, the triggering file path, where one applies, as `blockedPath`, and the ID of a sub-agent as `agentID`. Any of the three can be missing.

```typescript
const canUseTool: CanUseTool = async (toolName, input, options) => {
  console.log(options.decisionReason, options.blockedPath, options.agentID);
  return { behavior: "deny", message: "Needs review" };
};
```